When one problem blocks all the supplier emails at once, it is written a single time, in a notice placed above them. Moving it there must never make a draft look cleared, so each held draft keeps a brief status line above its block saying that it is held. That line also adds whatever applies to one supplier only, for example "and Example Plating is not confirmed approved for black oxide", and such details stay out of the shared notice. Claude for Manufacturing's `supplier-quote-request` skill sets this layout at step 9.